A developer at a design agency built a Model Context Protocol (MCP) client that keeps a sidebar of project files up to date. His code opens an HTTP GET connection to hear from the server and subscribes to individual files one by one. Upgrading to MCP specification revision 2026-07-28, he finds neither mechanism in the protocol anymore.

That revision replaced the HTTP GET endpoint and the `resources/subscribe` and `resources/unsubscribe` methods with `subscriptions/listen` (SEP-2575). It is a single long-lived stream, delivered as the response to a POST, that carries server-to-client change notifications the client has opted in to. He removes the GET listener and the subscribe and unsubscribe calls, then sends one `subscriptions/listen` request that opts in to the notification types his sidebar needs, such as `resourcesListChanged` and `resourceSubscriptions`.